Copied commands keep aiming at a namespace that doesn't exist in a newspaper's cluster, where the link between Claude and the photo archive was installed as `archive-link` with Kustomize. The engineer is correcting a wrong domain or ID on a Claude Enterprise MCP tunnel, and that procedure has default conventions that hold unless a step says otherwise:

- Helm commands assume `values.yaml` and the name `mcp-tunnel`.
- Docker Compose commands are run from the install's deployment directory.
- An install under a different name substitutes that name for `mcp-tunnel` in every step and command, including those on linked pages.
- Argo CD and `kubectl apply` installs, Kustomize included, take the Helm instructions wherever their tool has none of its own.

The newspaper's engineer therefore follows the Helm steps and writes, for example, `kubectl -n archive-link` where a command shows `kubectl -n mcp-tunnel`.